# Leads Instead of Answers: The Idea Behind `research-start`

Anthropic's GitHub repository anthropics/claude-for-legal contains a plugin called legal-clinic, titled "Claude for Law School Clinics." Law school clinics are programs in which law students, supervised by clinical professors, provide free legal services to people who can't afford representation. One of the plugin's skills, `research-start`, builds a research roadmap for a legal issue. The roadmap names statutes to check, case law areas to investigate, regulatory frameworks and Westlaw search terms. These items are leads and frameworks. They are not authoritative citations, and the student has to verify and develop every one of them.

The skill explains why it stops there. Legal research is essential to clinical education, it says, but the opening stage is often the most time-consuming and least educational part: working out what to research, locating the right statute and understanding the framework. Students spend hours finding the starting point before the actual research can begin. The skill hands over that starting point while stating that nothing in it is verified or authoritative, and that all of it is a lead for the student to run down.

Its title for this approach is "Roadmap, Not Research," and it calls the limit "a pedagogical safeguard, not just an ethical one." In its words, "Students still learn to research. They just start from a better place."

Case law shows the principle at work. Claude is told to list areas rather than cases, so that finding the cases remains the student's job. For a habitability defense to eviction, the skill's example areas are the leading case establishing the implied warranty of habitability, the conditions that qualify, procedural prerequisites such as notice, withholding rent or escrow, and whether the remedy is an offset against rent owed or a separate damages claim.